Planning next quarter's editorial calendar, a B2B content strategist wants to know what her company has failed to publish that rivals already have. The content gap analysis in the `/seo-audit` skill, part of Anthropic's Marketing plugin in the anthropics/knowledge-work-plugins repository, identifies what is missing from a content strategy. It looks at competitor topic coverage: topics and keywords competitors rank for that her site does not cover. It checks for missing content types, formats competitors use that she doesn't, such as guides, comparison pages, glossaries, tools and templates. It finds funnel gaps, meaning missing content at the awareness, consideration or decision stage of the buyer journey. It also looks for topic clusters, which are opportunities to build pillar pages with supporting content. She can request content gap analysis as the audit type when she runs `/seo-audit`.